**Why uncited fraud findings never reach a referral**

An allegation survives in a Medicare/Medicaid claims screening only if it cites a public rule and a separate recalculation arrives at the same value. Findings that lack a citation are removed, and so are findings whose numbers fail to reproduce. The fraud-detection skill in Anthropic's anthropics/healthcare GitHub repository calls this policy "citation-or-zero", and it enforces the policy through its citation gate, the script `scripts/gate.js`.